**"Please confirm your email" and Claude Code login errors with OneLogin**

"Please confirm your email" is a message a person may see when the OneLogin single sign-on (SSO) callback shows a different email than the one they entered at login to Claude. It is one symptom of a mismatch between the emails that SSO and SCIM provisioning send. A related symptom appears in the Claude Code CLI, which shows an email mismatch error during its authentication flow. Both belong to a problem found in Enterprise plans and Console organizations using SCIM provisioning.